**Where an MCP client sends its list of relevant directories**

A retried request, rather than a standalone reply, is what carries a client's list of filesystem locations back to a server in Model Context Protocol (MCP) version `2026-07-28`. The client places a result like the one below inside the retried request's `inputResponses`:

```json
{
  "roots": [
    {
      "uri": "file:///home/user/projects/myproject",
      "name": "My Project"
    }
  ]
}
```

That payload answers the server's `roots/list` input request, part of the Roots feature deprecated as of `2026-07-28`.